The autoscaling orchestrator is a second process that you host for a Claude Code self-hosted environment, and it starts runners as sessions queue. Runners are the programs inside your network that execute cloud sessions. The orchestrator is one of two options: you can instead start runners yourself and keep them running. Self-hosted environments are in public beta on Team and Enterprise plans.